**Reference: Tools in the Descript Plugin for Claude**

Descript is offered in the Claude marketplace as a plugin for transcribing, editing, cleaning up, and clipping videos and podcasts. Its entry at claude.com/marketplace/plugins/descript names twenty tools. They are grouped below by the subject that each name refers to.

Editing, transcription and clips:

```
prompt_project_agent
transcribe_audio_video
create_social_clips
```

Import:

```
import_media
import_drive_media
import-claude-motion-from-url
```

Publishing and export:

```
publish_project
export_transcript
export_timeline
```

Drive, folders and projects:

```
search_drive
list_projects
get_project
list_folders
get_drive_info
open_descript
```

Jobs, upload status and feedback:

```
wait_for_job
list_jobs
cancel_job
report_upload_status
send_feedback
```

One name differs in style from the rest: `import-claude-motion-from-url` is written with hyphens, while the other nineteen use underscores.

The words "project" and "drive" recur in these names, and both appear in the plugin's description of how it works. A project is where edits land: Underlord, Descript's AI editor, makes each edit in a Descript project that the user can open and finish by hand. The Descript drive is one of three starting points for a job, alongside a file or a link, after which the user describes the result they want, such as a cleaned-up podcast episode or an interview cut down to its best moments.